**Q: Claude Code downloaded an HTML file from my connected app and the name has an extra extension on it. Why, and are there download limits I should know about?**

Claude Code adds `.bin` or `.txt` to some file types when it saves them, and `.html` is one of them. Rename the file to open it.

For limits, file transfers with connectors (in beta) let Claude save files of up to 500 MB each and up to 10 files at a time from a connected app. There's a time limit as well: most files have five minutes to download.